The display scale factor is an extra divisor for applications that act on a screen with coordinates from the Claude API. It applies when screenshot pixels differ from the display's logical coordinates, as on HiDPI displays. First map Claude's pixel coordinates from the resized image it processed back to the screenshot's dimensions, then also divide by the factor to obtain logical coordinates.